**How does the one-time rewrite after moving a long conversation to the 1-hour cache compare with a normal cached turn, model by model?**

Anthropic priced both on October 21, 2026, from the `usage` fields at list prices, at just over 100,000 tokens with `max_tokens` at 16. The rewrite is the first 1-hour request that adds a turn to a conversation previously in the 5-minute prompt cache.

| Model | Rewrite turn (USD) | Cache-reading turn (USD) |
| --- | --- | --- |
| Claude Fable 5.1 | $2.01 | $0.026 |
| Claude Opus 5.5 | $0.80 | $0.020 |
| Claude Sonnet 5.5 | $0.40 | $0.010 |
| Claude Haiku 5.5 | $0.10 | $0.005 |

The Claude Haiku 5.5 row uses its long context prices. Subsequent 1-hour requests went back to reading the cache.